Access to the Enterprise Frontier Safeguards (EFS) eligibility list opens once a platform is approved and has accepted the EFS terms. The platform downloads each version of Anthropic's list once, using the same requests as for zero data retention (ZDR), and stores the version's ID. Under the platform's Agreement with Anthropic the list is confidential. It may be used only to check eligibility and shared only with people in the organization who need to see it for that work.